**The Claude workspace ID**

The Claude workspace ID identifies the workspace that Claude Desktop on 3P (third-party inference) connects to in Claude Models on Google Cloud (Anthropic managed). To find it, open the Claude Console from Google Cloud and go to **Settings > Workspaces**. Opening the Claude Console takes a role such as `roles/claude.admin`. A person who lacks that access should ask someone with the role to supply the ID.